**Q: Is Cucumber Studio MCP just a scenario browser, or does it claim to do more than that?**

It claims more. Scenario browsing is one of four features that the Claude plugin marketplace listing names for Cucumber Studio MCP, a Model Context Protocol (MCP) server that connects LLMs to Cucumber Studio's testing platform. The other three are project management, access to reusable test steps and test execution monitoring. According to the same listing, these features come "with comprehensive error handling and type safety". That description of error handling and type safety is the listing's own claim about the server.